The maintainer of a wine pairing assistant is drafting a request body and wants the complete list of settings for pointing a Claude workspace at the company's activated Google Cloud Storage bucket. For Enterprise Frontier Safeguards (EFS, in beta), the Admin API workspace update takes up to three fields under `inference_data_privacy`. `safeguards_storage` names the bucket for Sealed Safety Data, `human_review` turns Anthropic Human Review off, and the optional `transcripts_storage` also sends Transcripts and Safety Cases to the bucket. That last field uses type `external` with the same `id` and belongs in the same request. The first two look like this in Python:

```python
inference_data_privacy = {
    "safeguards_storage": {
        "type": "external",
        "external_storage_id": "estrg_01SDCCSbTxrXDpWc1phhtcfK",
    },
    "human_review": {"type": "disabled"},
}
```

The attach isn't immediate. Confirm that objects arrive in the bucket before sending any traffic that must be stored there.